If Claude outputs a wrong or hallucinated coordinate while operating a desktop with the computer use tool, its reasoning can point to what went wrong. That text is absent unless requested, because every model that supports the `computer_toolset_20260801` toolset, Claude Sonnet 5 among them, leaves thinking text out by default. To receive summarized thinking, put the `display` field in the request's thinking configuration with this value:

```json
"display": "summarized"
```